An associate at a law firm spends part of every afternoon moving text between windows: a document from the firm's repository, a contract record, a research result, and then a long message explaining the background to an AI assistant all over again.

Claude for legal teams addresses this by connecting Claude to the tools that legal teams already use. Anthropic names iManage, NetDocuments, Ironclad and Bloomberg Law among them. The stated aim is to skip the re-explaining, copy-pasting and tab-switching. For the associate, that means Claude can be connected to those systems directly instead of depending on what he pastes into the conversation by hand.